Turning on IPv6 in the workspace VM of Claude Desktop on 3P (third-party) takes a single Connection setting, and its key name depends on the version. Versions earlier than 19.28495.0 named it `coworkVmIpv6Enabled`. The current name is `workspaceVmIpv6Enabled`. An administrator who finds `coworkVmIpv6Enabled` in an older configuration is looking at the earlier name of the same setting, which is badged as working with Admin Console deployments.